**My dad has never used Claude. Can I still share a chat with him, or would he have to pay for something?**

You can invite him, and a free account is all he needs. The invite email takes a person without a Claude account to a sign-up page with the invited address already filled in. After finishing sign-up, he lands on the chat you shared.

The address has to match exactly. If he signs in through Google or Apple with a different email from the one you invited, he'll see "You need access" instead of the chat. If you're sharing from a Team or Enterprise plan, inviting someone outside your organization also requires an admin to have turned on Share chats externally.